**I exported my company's proxy address in the terminal while Claude Code was already open, and nothing changed. Is it broken?**

It is working as designed. Claude Code takes its enterprise network configuration from environment variables, and that covers proxy servers, custom Certificate Authorities (CA), and mutual Transport Layer Security (mTLS) authentication, where the client presents its own certificate. Variables exported in your shell are read a single time, at startup. A session that is already running never sees edits you make to the shell environment afterward. Export the values first, then launch Claude Code again:

```bash
export HTTPS_PROXY=https://proxy.example.com:8080
```

Follow the same order, set first and launch second, for CA and client certificate variables too.